**Q: I heard batch jobs can produce 300k tokens of output. How is that enabled, and does it cover Claude Opus 5.6?**

It is a beta capability of the Message Batches API, enabled with this beta header:

```text
output-300k-2026-03-24
```

With the header, up to 300k output tokens are supported on Claude Opus 5.5, Claude Opus 5, Claude Sonnet 5.5, Claude Sonnet 5, Claude Haiku 5.5, Claude Opus 4.8, Claude Opus 4.7, Claude Opus 4.6, and Claude Sonnet 4.6. Claude Opus 5.6 isn't among those models, so don't plan on 300k output from it. Its stated max output is 128K tokens, the synchronous Messages API limit.